An interface can show nothing for much of a long agentic turn even though the model is writing notes on its findings and next steps. This can happen with Claude Fable 5.2 when the client displays `text` blocks alone, because the notes between tool calls arrive in another block type. Their content is also blank unless `thinking.display` is changed from its default, `"omitted"`. These notes come back as progress-update `thinking` blocks.